**More pixels than the question requires**

A photo-sorting app built on the Claude API may upload pictures exactly as the camera produced them, even when the task is a coarse label. Images are input, and uncached input tokens push back the first token of the response. Where that opening wait is the one users feel, match each picture's resolution to what the job calls for. This image sizing belongs to trimming input tokens, and an eval should confirm that answers hold up afterward.